**`def.yml` for a custom Claude Approvals classifier**

`def.yml` is the file that defines a custom classifier in Claude Approvals, a public beta for Team and Enterprise plans. It holds the question for the model under `prompt` and the answers that the model can pick under `outputs`. The classifier itself is a folder in the repository, `.claude/classifiers/<name>/`, on the default branch, and the file is saved inside that folder. A classifier named `change_risk` therefore has this path:

```text
.claude/classifiers/change_risk/def.yml
```